Anthropic's "Building agents with the Claude Agent SDK" (September 29, 2025) recommends testing an agent after going through the agent loop (gather context, take action, verify work) a few times, and making sure it is well equipped for its tasks. The best way to improve an agent, it says, is to look carefully at its output, especially the cases where it fails, and to put yourself in its shoes: "does it have the right tools for the job?"